# Deny, allow or stay silent: two Python hooks compared in the Claude Agent SDK

A `PreToolUse` hook is a Claude Agent SDK callback that runs before a tool call and can return a `permissionDecision`. The two Python callbacks below use opposite decisions and share the same fallback.

The first inspects an argument. It reads `file_path` from the tool input and denies the call when the path starts with `/etc`:

```python
async def block_etc_writes(input_data, tool_use_id, context):
    file_path = input_data["tool_input"].get("file_path", "")

    if file_path.startswith("/etc"):
        return {
            "systemMessage": "Remember: system directories like /etc are protected.",
            "hookSpecificOutput": {
                "hookEventName": input_data["hook_event_name"],
                "permissionDecision": "deny",
                "permissionDecisionReason": "Writing to /etc is not allowed",
            },
        }
    return {}
```

The second inspects the tool's name. It ignores other events and approves three read-only tools:

```python
async def auto_approve_read_only(input_data, tool_use_id, context):
    if input_data["hook_event_name"] != "PreToolUse":
        return {}

    read_only_tools = ["Read", "Glob", "Grep"]
    if input_data["tool_name"] in read_only_tools:
        return {
            "hookSpecificOutput": {
                "hookEventName": input_data["hook_event_name"],
                "permissionDecision": "allow",
                "permissionDecisionReason": "Read-only tool auto-approved",
            }
        }
    return {}
```

In TypeScript, the approval hook casts its input to `PreToolUseHookInput` and performs the name test as `readOnlyTools.includes(preInput.tool_name)`.

The decisions differ in effect. A `"deny"` stops the tool call. An `"allow"` auto-approves Read, Glob and Grep by skipping most permission prompts, and some prompts can remain. Both callbacks end with `return {}`, which expresses no decision. For the approval hook, a tool such as Write or Bash therefore goes on to the normal permission checks, and for the blocking hook, so does a call on a path outside `/etc`.

Both listings show only the callback. To run either one, register it under `PreToolUse` in the `hooks` field of `ClaudeAgentOptions`.